# HubSpot and Salesforce Compared in the `crm-autopilot` Cleanup

The deal cleanup checklist in `crm-autopilot`, a skill in Anthropic's small-business plugin (GitHub repository anthropics/knowledge-work-plugins), is written with HubSpot's field names. The same checks run on Salesforce, where they read fields on the `Opportunity` object through the discover → describe → dispatch_readonly flow described in the file `salesforce-fields.md`.

| Check | HubSpot | Salesforce |
|---|---|---|
| Last activity | `notes_last_updated` | `LastActivityDate` |
| Next step | `hs_next_step` | `NextStep` |
| Stage | `dealstage` | `StageName` |
| Close date | `closedate` | `CloseDate` |
| Amount | `amount` | `Amount` |
| Associated contacts | deal associations | `OpportunityContactRoles` subquery |
| Notes | notes on the deal | `Task` and `Event` records against the opportunity |

Several conditions attach to the Salesforce column. A null `LastActivityDate` means that nothing was ever logged. Both `StageName` and `Amount` are flag only, so the skill tells Claude to report a discrepancy in them and never write a new value.

Contacts involve more than one record on Salesforce. Where HubSpot uses deal associations, Salesforce links people to an opportunity through an `OpportunityContactRole`. A person missing from the deal is first created as a `Contact`, or reported as an existing unconverted `Lead`, and only after that is a role proposed. Claude is told to announce both the `Contact` and the role before writing them.

Notes also take a different shape. HubSpot's check reads the notes on the deal, while the Salesforce check reads `Task` and `Event` records. A clarifying note on Salesforce is added as a new `Task` with `Status` = Completed, and it is never made by editing an existing record.